Test a Telemetry Destination, a beta Organization endpoint of the Claude API that sends a test span to an OpenTelemetry destination, responds with status 200 whether or not the destination answered with a 2xx status. The outcome appears in the response's `result`, which has either the type `success` or the type `failure`. A `failure` carries its reason in `error`.

```
POST /v1/organizations/telemetry_destinations/{destination_id}/test
```